Web search and citations both affect prompt caching in the Claude API when they are toggled. Turning either one on or off between requests invalidates two caches: system and messages. The cache is a prefix hierarchy ordered `tools` → `system` → `messages`, in which invalidating a level also invalidates what follows, and these toggles take effect from the system level onward.